Amara supports the meeting rooms at a publishing house and wants her tool to show how one office is configured, then let her adjust it. The Zoom Rooms API exposes location settings for this. The `rooms.md` reference in the Zoom plugin, part of the anthropics/knowledge-work-plugins repository, lists the pair of operations.

```
GET   https://api.zoom.us/v2/rooms/locations/{locationId}/settings
PATCH https://api.zoom.us/v2/rooms/locations/{locationId}/settings
```

She reads the settings with `GET` (operation ID `getZRLocationSettings`) and updates them with `PATCH` (operation ID `updateZRLocationSettings`). The `/settings` ending matters, because the same path without it addresses the location profile. These calls are also distinct from `/rooms/{id}/settings`, which covers a Zoom Room's own settings. Exact scopes for both location operations come from their Zoom API Hub pages.